**Q: I'm new to Claude Code plugins. Do I always have to add a marketplace first and then install from it as a separate step?**

Not since Claude Code 2.1.292, which added a `--marketplace <source>` option to `claude plugin install`. A marketplace is a place that plugins are installed from. With the option, a single command adds the marketplace if it is needed and then installs the plugin from it.

The option does not bypass any rules on which marketplaces may be added. Adding a marketplace this way goes through the same policy checks as the dedicated command, `claude plugin marketplace add`.